**What the MCP Inspector hides and keeps when DPoP is on**

In the MCP Inspector's Network log, the `DPoP` request header shows up redacted, the same treatment `Authorization` receives. Clearing the tokens also clears the key that signed those proofs, and running with `MCP_INSPECTOR_PERSIST_TOKENS=none` means the key is never saved. Otherwise its private half sits in the secret store, never in `oauth.json`. This is the DPoP key, generated when the experimental sender-constrained token option is enabled for a server.